A passing result doesn't end the Docker Compose check of a Claude Enterprise MCP tunnel client's connection to Anthropic, because even a pass has a troubleshooting case to follow. The result comes from the `doctor` command, found under "The tunnel client never connects". Helm installs verify the same link differently after a failed request: you confirm that every pod is Ready, which requires at least one connection.